**Livelier brainstorming, missing watermark?**

*Our naming tool felt dull, so I bumped up the temperature on Claude Haiku 4.5. A colleague muttered something about the AI watermark. Did I break anything?*

Possibly. A Claude API request to Claude Haiku 4.5 with a non-default `temperature` might return text without Anthropic's text watermark, the marking that supported Claude models' generated text carries. Switching to another sampling parameter doesn't avoid the issue, because a non-default `top_p` or `top_k` brings the same risk.

Changing models within this group doesn't help either: Claude Sonnet 4.5, Claude Sonnet 4.6, Claude Opus 4.5, Claude Opus 4.6, and Claude Opus 3 (model access on request) share the caveat. If your tool's output needs the watermark, drop all three parameters from the request.